**The design principle of payroll-prep**

The payroll-prep skill in Anthropic's small-business plugin calls payroll the finance workflow with the least room for error. Its reasoning is a comparison: a wrong invoice gets corrected next week, while a wrong paycheck is a person who cannot cover rent and is the fastest way for an owner to lose a crew. The whole skill is built around that asymmetry, which it sums up as "the machine assembles and checks, the owner decides."